An operations lead at a game studio supports titles that run on several different blockchains. Before his team adopts anything new, he wants to know how much of their routine infrastructure work could be done by typing ordinary requests in Claude, and whether the range of chains is wide enough to matter.

QuickNode's listing in the Claude marketplace answers both questions. By its account, the QuickNode connector lets users manage endpoints across 80+ chains and 135+ networks. It names three further kinds of work: monitoring logs and usage, configuring rate limits and security controls, and handling billing visibility. All of this is done from natural language, so the lead describes what he needs in everyday sentences. To see which chains are included, the connector also provides a tool called `list-chains`.